**Worked Example: Scaffolding a Controlled-Chaos Sketch**

Suppose Claude, following the algorithmic-art skill in Anthropic's anthropics/skills repository, has written an algorithmic philosophy (the manifesto that guides the code) about controlled chaos. For that theme the skill offers three ideas to consider: random variation held within strict boundaries, bifurcation and phase transitions, and order that emerges from disorder. The p5.js scaffolding is assembled in three parts.

The first part is the seed. The skill says to always use one so that results are reproducible, and it calls the approach the Art Blocks pattern. Either a fixed number or a hash from user input will do, and it is passed to two functions:

```javascript
let seed = 12345; // or hash from user input
randomSeed(seed);
noiseSeed(seed);
```

The second part is the `params` object of tunable values, in which `seed` always appears:

```javascript
let params = {
  seed: 12345,  // Always include seed for reproducibility
  // colors
  // Add parameters that control YOUR algorithm:
  // - Quantities (how many?)
  // - Scales (how big? how fast?)
  // - Probabilities (how likely?)
  // - Ratios (what proportions?)
  // - Angles (what direction?)
  // - Thresholds (when does behavior change?)
};
```

What fills it depends on which properties of this system need tuning, not on any list of "pattern types". For a piece built on phase transitions, a threshold marking when behavior changes would be a natural entry.

The third part is the standard canvas structure:

```javascript
function setup() {
  createCanvas(1200, 1200);
  // Initialize your system
}

function draw() {
  // Your generative algorithm
  // Can be static (noLoop) or animated
}
```

Initialization belongs in `setup()`, after `createCanvas(1200, 1200)`. The generative algorithm belongs in `draw()`, and it can be animated or made static with `noLoop`.